EvenUp's AI Drafts pipeline prepares a case record before any writing happens. It sorts every document by type, such as billing statement, clinical note or intake form, so that each page is asked only what it can answer. Each fact keeps a citation to its source page, duplicates are merged, and the whole record is settled once, before drafting starts. The reason given in Anthropic's case study is that nothing downstream would catch two parts of the system disagreeing about the same fact.